**Troubleshooting: Claude miscounts the objects in an image**

**Symptom.** You send a photo of marbles through the Claude API with the text "How many marbles are in this image?" and the number in the reply is wrong.

**Likely cause.** Counting objects is among the tasks that Claude's vision capabilities support, along with describing an image, comparing multiple images and performing complex visual analysis. The weak point is the prompt. Simple prompts often lead to poor results with images, and a bare question like this one might return an incorrect count. Images call for the same prompt engineering techniques that you would apply to text.

**Fix.** Replace the question with a methodology, meaning an explicit procedure for Claude to follow. This version has Claude number the marbles individually and then check the total by a second route:

```text
Analyze this image of marbles and determine the exact count using this methodology:
1. Begin by identifying each unique marble one at a time. Assign each a number as you identify it.
2. Verify your result by counting with a different method. Start from the bottom-left corner and work row by row, from left to right.
What is the exact, verified number of marbles in this image?
```

**Other remedies.** Three techniques can dramatically improve Claude's accuracy on image tasks:

- Supply detailed guidelines and analysis steps, as the prompt above does.
- Add one-shot or multi-shot examples, that is, one or several examples placed in the message.
- Break a complex task into smaller steps.